The Usage and Cost Analytics API on Claude Platform provides endpoints for usage data and endpoints for cost data. Queries work with dimensions, which break the data down, and filters, which narrow it. The API uses a beta header. It also places limits on date ranges and on time buckets, the intervals into which results are grouped.